An operations director at a freight company has been told to put AI agents into production this year. She has a list of security worries but no sense of what to tackle first, and she wants an order of work that her teams can repeat for each new agent.

Anthropic's "Zero Trust for AI Agents" guide gives her one in its agent implementation workflow. The guide says that successful implementation requires a defined, repeatable process built on the security architecture it describes, with each phase addressing specific security controls while mitigating identified threats. The first four phases run in this order:

1. Identify requirements.
2. Manage supply chain risks.
3. Define agent boundaries.
4. Defend against prompt injection.

She would therefore settle goals and constraints first, verify that components are tamper-free, fix exactly what each agent may do, and then control and clean the information presented to it.